**Bugs that the reviewer found but never mentioned**

An automated code review can examine the code in full depth and still stay silent about real problems, especially lower-severity ones. One explanation lies in the prompt. Phrases like "don't nitpick," "be conservative," and "only report high-severity issues" set a bar for what gets reported. Compared with earlier models, Claude Sonnet 5 might hold to that bar more faithfully, so it may locate a bug, judge that the bug falls short of the threshold, and omit it from the review.